# Claude Console or Admin API: two routes to a new EFS bucket

A workspace on Enterprise Frontier Safeguards (EFS, in beta) that uses a customer-owned Amazon S3 bucket can be moved to another S3 bucket from the Claude Console or through the Admin API. Both routes follow the same outline: the new bucket is created and connected first, and each workspace on the old bucket is then pointed at the new one.

| Stage | Claude Console | Admin API |
| --- | --- | --- |
| Prepare the new bucket | Create and connect it | Also register and activate it |
| Move Sealed Safety Data | Select the new bucket under **Sealed Safety Data storage** | Send the attach request with the new bucket's ID |
| Move Transcripts and Safety Cases, if they use the old bucket | Select the new bucket under **Safety Case and Transcript storage** | Set `transcripts_storage` to the new bucket's ID in the same request |
| Commit | Save | The request carries both changes |

The second and third rows are separate settings, so check both for every workspace. In either route, replace the old bucket directly. If you take it off the workspace first, new Sealed Safety Data can go to Anthropic-managed storage.

Two situations need your Anthropic account team:

* **The target is Google Cloud Storage.** Moving from S3 to a Google Cloud Storage bucket requires talking to the account team, because Anthropic limits the number of buckets.
* **Your organization is on Claude Platform on AWS.** Ask the account team before you change the bucket.

After the move, keep the old bucket and Anthropic's access to it, since the change isn't immediate.